`/regulatory-legal:customize`, in Anthropic's claude-for-legal repository, describes what follows when a user tightens the materiality threshold, the profile setting that filters the output of the feed sweep `/reg-feed-watcher`. The skill's example explanation reads: "`/reg-feed-watcher` digest will be shorter — items below the new threshold will drop from the weekly digest but stay searchable." The filtered items therefore leave the digest and can still be found by searching.